# How to Log In to the MCP Registry with Your GitHub Account

These steps authenticate the `mcp-publisher` CLI so that you can publish an MCP server to the official MCP Registry under your personal GitHub namespace. Authentication is mandatory before publishing, and the method you pick fixes the namespace of the server's name. The registry is in preview, and breaking changes or data resets may happen before general availability.

1. **Check the name.** With GitHub authentication, the name in `server.json` must follow `io.github.username/*` (or `io.github.orgname/*` for an organization). The user `alice` could publish `io.github.alice/weather-server`.

2. **Start the OAuth flow** from your server project directory:

   ```bash
   mcp-publisher login github
   ```

3. **Read the code** that the CLI prints:

   ```text
   Logging in with github...

   To authenticate, please:
   1. Go to: https://github.com/login/device
   2. Enter code: ABCD-1234
   3. Authorize this application
   Waiting for authorization...
   ```

4. **Authorize.** Open the link, follow the prompts and enter your code.

5. **Return to the terminal** and look for:

   ```text
   Successfully authenticated!
   ✓ Successfully logged in
   ```

**Limitation:** this interactive device flow cannot currently publish to an organization namespace. It authenticates against a GitHub App, and GitHub App user tokens cannot read organization memberships, so the registry grants your personal namespace only. Your role in the organization and the visibility of your membership make no difference. Issue #1468 in `modelcontextprotocol/registry` tracks the problem.

An organization Owner can work around it with a Personal Access Token (PAT) that can read the organization role, passed as `mcp-publisher login github --token <YOUR_TOKEN>`. Such a token, classic or fine-grained, needs no repository scopes, since the registry neither reads nor writes your code.